How many seats remain across the stalls and the balcony? A community theater's box-office assistant lets Claude request that sum, and the Go backend has to spot the request in the reply and pull out both numbers.

A manual tool loop in the Claude Go SDK does this with a type switch on `block.AsAny()`, matching `anthropic.ToolUseBlock`, the variant that represents a tool call. The arguments are then decoded into a tagged struct:

```go
switch variant := block.AsAny().(type) {
case anthropic.ToolUseBlock:
    var in struct {
        A int `json:"a"`
        B int `json:"b"`
    }
    if err := json.Unmarshal([]byte(variant.JSON.Input.Raw()), &in); err != nil {
        log.Fatal(err)
    }
}
```

The tags match the property names in the tool's input schema. This switch runs for each block of `resp.Content`, and only after a `tool_use` stop, since other stops can cut a call off.